The settings screen of a small desktop app shows a dropdown of Claude models, filled from an array that its developer edits by hand. He wants the Rust app to ask the API instead, and also to look up whichever single ID a user has saved.

Both needs are covered by the models accessor of the Anthropic Rust SDK (`anthropic-sdk-rust`). `client.models().list(ModelListParams)` calls `GET /v1/models` and returns `Page<ModelInfo>`, which suits the dropdown. `client.models().retrieve(ModelRetrieveParams)` calls `GET /v1/models/{model_id}` and returns one `ModelInfo`, which suits the saved ID.

```rust
client.models().list(list_params).await         // ModelListParams
client.models().retrieve(retrieve_params).await // ModelRetrieveParams
```

Each method takes its own params struct, and awaiting the call produces the type named above.